On May 1, 2024, Anthropic addressed two needs in one announcement: a shared workspace for teams using Claude, and access to Claude from anywhere, at any time. For teams, the update was a new plan with more usage and with user and billing management, called the Claude Team plan. For access on the go, the update was a free app on the Apple App Store, the Claude iOS app.